**Briefing: what the error details contain in the Claude API's beta IP Allowlist**

Developers who write error handling for the Claude API's beta IP Allowlist endpoints, which read and replace an organization's list of IP ranges, deal with a consistent error shape. Six errors use HTTP status 400:

- `ip_allowlist_cannot_remove_last_range`
- `ip_allowlist_duplicate_range`
- `ip_allowlist_range_too_broad`
- `ip_allowlist_too_many_changes`
- `ip_allowlist_too_many_ranges`
- `ip_allowlist_would_lock_out`

Every one of the six has an `error_code` and a `details` object, and the `details` object repeats the same `error_code`.

Some details objects point to a specific address or network. For `ip_allowlist_duplicate_range`, raised when two elements of `ip_ranges` are the same network, the string `ip_range` holds that network, normalized. For `ip_allowlist_range_too_broad`, raised when an added range is broader than the API accepts, `ip_range` holds the normalized range and `min_prefix_length` gives the shortest prefix accepted for its IP version. For `ip_allowlist_would_lock_out`, raised when the list is enforced and the new list omits the address the request came from, the string `current_ip` holds that address.

Four details objects in the reference carry nothing beyond `error_code`. They belong to `ip_allowlist_busy`, `ip_allowlist_cannot_remove_last_range`, `ip_allowlist_changes_disabled` and `ip_allowlist_version_mismatch`. Of those four, only `ip_allowlist_cannot_remove_last_range` is among the six errors with status 400. A handler for any of the four has no further detail field to read and acts on the code alone.